# How to add elicitation support to an MCP client

These steps follow the 2026-07-28 Model Context Protocol (MCP) specification. Elicitation is the feature through which a server asks the user for input by way of the client, either with a form (form mode) or by sending the user to an external URL (URL mode).

1. **Declare the capability on each request.** A client that supports elicitation MUST place `elicitation` in `_meta.io.modelcontextprotocol/clientCapabilities` every time:

   ```json
   {
     "_meta": {
       "io.modelcontextprotocol/clientCapabilities": {
         "elicitation": {
           "form": {},
           "url": {}
         }
       }
     }
   }
   ```

2. **Support at least one mode.** Declaring the capability commits the client to `form`, `url` or both. An empty `"elicitation": {}` means `{ "form": {} }`, a rule kept for backwards compatibility. Servers MUST NOT send a mode that the client does not support.

3. **Read `mode` and `message`.** Each `elicitation/create` request includes `message`, a human-readable string explaining why the interaction is needed, and `mode`, either `form` or `url`. Form requests MAY leave `mode` out, and the client MUST handle such a request as form mode.

4. **Pre-populate defaults.** Any property in a form schema can have an optional `default`. A client that supports defaults SHOULD fill the fields with those values.

5. **Build the required UI.** The interface pattern is the implementer's choice, but it MUST identify the requesting server, respect user privacy, and offer clear decline and cancel options. Forms MUST be open to review and modification before sending. Before navigating to a URL, the client MUST clearly display the target domain or host and gather consent.